An operations lead at a logistics company notices that Claude, working in the team's Slack channels, often discovers better ways to do a task. Each time, someone has to copy the lesson into Claude's instructions by hand.

Claude Tag can propose those changes itself. The organization puts its skills, which are instructions that teach Claude a tool or process, in a git repository with auto-sync and grants Claude write access to that repository. Claude can then open pull requests that improve its own skills from what it learns working in channels. It does so when asked, not unprompted. A person reviews each pull request, and once it is merged, every channel picks up the update.